Among the seven IAM roles that give Anthropic access to a customer-owned storage bucket on Amazon S3 (Enterprise Frontier Safeguards, beta), only one has `kms:DescribeKey` on the bucket's KMS key, alongside `kms:GenerateDataKey` and `kms:Decrypt`. It handles test objects under `verify/`: writing, reading, and deleting them and their versions, and listing object versions in that prefix. Reading the bucket's configuration, listing `inventory/`, and reading the inventory report manifests there are also allowed. This is the role whose name ends in `verify`.